**Worked example: sizing and pricing a large request on Claude Opus 4.8**

Suppose a developer wants Claude Opus 4.8 to read 300,000 tokens of material and write a 20,000-token report. Three published figures settle where the job fits and what it costs at the listed rates.

*Does the input fit?* The answer depends on the platform, because the context window (the number of tokens the model can work with at once) is not the same everywhere. Claude Opus 4.8 has 1M tokens of context by default on the Claude API, Amazon Bedrock and Google Cloud, and 300,000 tokens is well inside that. On Microsoft Foundry the window is 200K tokens, which the input alone exceeds. This job fits on the first three platforms and does not fit in one request on the fourth.

*Is the report too long?* Claude Opus 4.8 can produce up to 128K output tokens, so 20,000 tokens is within the limit.

*What does it cost?* Anthropic prices Claude Opus 4.8 at $5 per million input tokens and $25 per million output tokens.

- Input: 0.3 million tokens × $5 = $1.50
- Output: 0.02 million tokens × $25 = $0.50
- Total: $2.00

An output token costs five times as much as an input token, which is why the short report accounts for a quarter of the bill. A 128,000-token output would come to $3.20 for the output alone. Since these rates are unchanged from Claude Opus 4.7, the same token counts give the same totals on that model.